Intelligent routing and resolution is a customer service capability described in Anthropic's financial services guide to building autonomous AI agents. Specialized Claude agents cover different service areas, including account inquiries, disputes and loan applications, and Amazon Connect routes each customer to the right agent immediately. Before a conversation begins, the system analyzes previous interactions, account status and real-time sentiment to provide context. The guide says the approach reduces support resolution times by understanding customer intent from first contact.